Before the busy season at a bicycle repair shop, the service lead, Anika, has three things to settle. She needs the written steps for taking in a repair, she needs to confirm which role is responsible for ordering parts, and she wants to know which mechanics have finished their training. The shop records all of this in Trainual.

With the Trainual plugin for Claude, she can handle these questions from Claude. The plugin lets users search processes, policies, and role responsibilities, and see who has completed their training. The intake steps are a process, the parts question concerns a role responsibility, and the mechanics' progress is training completion.

The results stay within what Anika's Trainual permissions allow. She adds the plugin through "Add to Claude" on its Claude marketplace listing.